**Q: I'd like fast mode on my Claude Managed Agents agent, but the example I copied has only `"model": "claude-opus-5-5"`. Where would a setting like that even fit?**

Switch `model` to its object form. The field accepts either a bare model ID string, as in your example, or an object with `id` plus three optional keys: `speed`, `effort` and `inference_geo`.

```json
{
  "name": "Quick triage",
  "model": {"id": "claude-opus-5-5", "speed": "fast"}
}
```

`speed` selects fast mode on a model that has it. `effort` takes `low`, `medium`, `high`, `xhigh` or `max`. `inference_geo` pins the geography serving model requests to `"us"` or `"global"`, and returns a 400 on a model that doesn't support pinning.

Be careful with per-session overrides: a session's `model` override replaces the agent's `model` object in full, so the agent's `effort` isn't carried over.